**Reference card: `domains.update` and `domains.delete` side by side**

Both Python SDK methods act on a single domain entry, the rule in a Claude Tag Bundle that allows or blocks Claude's requests to named hosts. They belong to the Claude Tag API, a beta (header `experimental-claude-tag-2026-10-21`) for Claude Enterprise organizations only, and need an Enterprise Admin API key with `write:claude_tag`.

| | `update` | `delete` |
|---|---|---|
| Purpose | Change which requests the entry matches | Remove the entry |
| Arguments | Entry ID, `bundle_id`, fields to change | Entry ID, `bundle_id` |
| Entry ID afterward | Unchanged | Returned in `bundle_domain_id` |
| What to read | For example, `domain.match.methods` | `"type": "bundle_domain_deleted"` in the response |
| Main hazard | A sent list replaces the stored list | Claude's access can widen |

**Reading the update column.** Anything left out of the request is preserved, but lists are never merged. To give an entry `POST` without losing its three default methods, send the complete set. The hosts aren't mentioned below, so they stay as they were:

```python
import anthropic

client = anthropic.Anthropic()

domain = client.beta.organization.claude_tag.bundles.domains.update(
    "apr_01Tk7mWb4XcQ9dF2yLs8Vn3e",
    bundle_id="capp_011CZkZjLP1cWxj5EtMmdgbq",
    match={"methods": ["GET", "HEAD", "OPTIONS", "POST"]},
)
```

**Reading the delete column.** Removing that same entry produces this confirmation:

```json
{
  "type": "bundle_domain_deleted",
  "bundle_domain_id": "apr_01Tk7mWb4XcQ9dF2yLs8Vn3e"
}
```

**Who can't use them.** Organizations with restricted changes are unable to add or update entries, and that category covers organizations whose data is stored outside the US. Read-only entries accept neither operation through the API.